**Does every labeled tool result require the wait tool?**

No. On the Claude Messages API, the wait tool entry in `tools` is mandatory when `messages` contain a running result or a late result, the two kinds of result that belong to async tools. A quick lookup that finishes at once and is answered a single time is neither kind. If your application runs that tool, its first `tool_result` can state the outcome with `status: "completed"` or `status: "failed"`, and that call creates no need to declare `wait`.